**@-mentions, IDE selections, notebooks, images and PDFs do not bring in a nested AGENTS.md**

Mentioning a file with `@` in a prompt, having a file or selection open in the IDE, or reading a notebook, image or PDF with the `Read` tool causes Claude Code's engine to attach the `CLAUDE.md` of that file's directory. None of these actions attaches a directory's `AGENTS.md`; a text `Read` is the sole trigger for it. The component with this narrower behaviour is agents-md, the built-in mod that supplies `AGENTS.md` files under `claude-md-or-agents-md` and `claude-md-and-agents-md`.